**Q: I'd like Claude Code to look over my repo and tell me how it would tackle a change before it touches any code. Which setting is that, and does it run anything in the meantime?**

Use Plan mode, one of Claude Code's permission modes. In it, Claude explores your project without editing your source files and compiles a plan of action before starting any work. It does run things during that exploration: Claude reads files and also runs shell commands to learn what it needs. So Plan mode isn't a mode in which nothing executes. What it holds back is edits to your source files, and what it produces first is the plan.